**Which helper fits which job: substituting an odd value for a struct, and reloading a saved request? Go, Claude API.**

The Anthropic Go SDK has one for each. `param.Override[T](any)` is the general tool for sending a custom value where a struct would normally go. With `FooParams` as a placeholder type, this sends a number instead of an object:

```go
custom := param.Override[anthropic.FooParams](12)
```

For reloading parameters from raw JSON, prefer `param.SetJSON`, available since SDK v1.20.0:

```go
param.SetJSON(b, &params) // b is the saved JSON
```

It has two advantages over `param.Override` for that case. You don't have to spell out the type parameter, and anyone reading the call can see that the intent is a round trip of stored JSON.